About 100 tokens per skill is the approximate startup cost Anthropic gives for an Agent Skill, covering just its name and description. Triggering the skill brings in the SKILL.md body, at under 5k tokens. Reference files, scripts, and templates add no tokens until the agent accesses them, and a script contributes only its output. These figures, from Anthropic's January 22, 2026 article, describe the metadata, instructions, and resources-and-code levels of progressive disclosure in Agent Skills.